Claude in Chrome can be used from Claude Cowork by describing the task in Cowork in plain language. A request might begin:

"Open the customer health dashboard in Chrome, pull every account showing yellow or red..."

Claude hands the browser steps to Claude in Chrome, which works on the web pages, and then takes the data back to continue the task in Cowork. If the dashboard needs a login, the user must already be signed in through the browser.